**Mock interview: classifying keys in a Managed Agents sandbox**

*The candidate is told that an agent runs on Claude Managed Agents (beta) in a cloud sandbox with `limited` networking, and that its code calls the Claude API.*

**Interviewer:** What would you need to know to say whether a call gets rejected?

**Candidate:** Two things. One is the action the call performs. The other is who owns the API key: the session's organization, meaning the organization that runs the session, or another Claude organization.

**Interviewer:** The key comes from a different workspace than the session.

**Candidate:** If that workspace is in the same organization, the key still belongs to the session's organization. All of its workspaces are included.

**Interviewer:** So every call goes through?

**Candidate:** No. Reading a session isn't affected with that key, but deleting a memory store fails regardless. That's why the action matters as much as the owner.

**Interviewer:** Now the key comes from a second organization that the same company pays for.

**Candidate:** That's another organization. Shared company ownership doesn't change the classification.

**Interviewer:** Is there any way for an outside key to escape that label?

**Candidate:** Yes, if its organization is one of your trusted organizations. API keys and access tokens from those don't count as another organization's.

**Interviewer:** Always?

**Candidate:** There's one exception. When the call triggers a Claude Code routine, the exemption doesn't hold, and the trusted organization's credential is treated as coming from another organization.